Halfway through a hunt, threat hunter Mei learns from a colleague that one of the affected machines matters far more than the others. She wants an AI assistant that she can redirect on the spot, not one that runs to the end and hands back a finished report.

CrowdStrike Charlotte AI supports this kind of human-agent collaboration. Investigations take place in what its Claude Marketplace listing calls a "dynamic canvas," which fuses analyst expertise with autonomous reasoning. Analysts guide the investigation in real time in two ways: they inject context, as Mei would with her colleague's information, and they set priorities, as she would by putting that machine first. The listing says this drives "sharper, faster analysis."